**Which platform pairs Claude Mythos Preview with `budget_tokens`?**

*I've got access to several clouds and figured any of them would do.*

Only the Claude API lists Claude Mythos Preview for extended thinking, the legacy mode where you set a reasoning token budget per request. Its status there is available, through the Messages API. Amazon Bedrock (either variant), Claude Platform on AWS, Claude Models on Google Cloud and Microsoft Foundry don't list it for this feature. A Python SDK request on the Claude API looks like this, with a budget of at least 1,024 tokens and below `max_tokens`:

```python
client = anthropic.Anthropic()

response = client.messages.create(
    model="claude-mythos-preview",
    max_tokens=16000,
    thinking={"type": "enabled", "budget_tokens": 10000},
    messages=[{"role": "user", "content": "Is 1,001 prime?"}],
)
```